**Q: When did Anthropic launch that personal finance thing in Claude? Is it finished or still in testing?**

Anthropic announced Personal Finance in Claude on November 5, 2026, and it was released as a beta. The changelog entry carries the "Beta" label and the title "Personal Finance in Claude is now available in beta." It lists the product as Claude and the account type as Individual, so the announcement covered individual accounts. Personal Finance is the Claude feature that lets people connect their bank and card accounts and ask questions about their money in their own words, with read-only access to those accounts.